**Reserved `mcp.*` event types in SEP-3415**

`mcp.resource.updated` (arguments `{uri}`), `mcp.{tools,resources,prompts}.list_changed` and `mcp.task.updated` (arguments `{taskId}`) are not defined features of the Model Context Protocol (MCP) Events extension. SEP-3415, the proposal created 2026-10-05, mentions these reserved event types only in its open questions. For task state, the SEP describes two existing routes by which clients learn of transitions: polling `tasks/get`, or receiving `notifications/tasks` on a live `subscriptions/listen` stream.